**List External Keys on Google Cloud (Anthropic managed)**

On Google Cloud (Anthropic managed), the Claude API's beta List External Keys endpoint is served from `claude.googleapis.com`. The URL names the Google Cloud project and the `global` location, then adds `claudeOrganization/invoke` before `/v1/organizations/external_keys`. Authentication uses a bearer access token printed by the gcloud command-line tool.

```bash
curl https://claude.googleapis.com/v1/projects/$ANTHROPIC_GOOGLE_CLOUD_PROJECT/locations/global/claudeOrganization/invoke/v1/organizations/external_keys \
    -H 'anthropic-version: 2026-10-21' \
    -H "Authorization: Bearer $(gcloud auth application-default print-access-token)"
```